Tax & Cost Considerations is part 4 of the Rebalance Rationale Memo template in Anthropic's Claude for Financial Advisors plugin. It records whether tax-advantaged accounts were rebalanced first, with the answer given as "yes" or "the household has none". It also holds estimated realized gains or losses, split into short-term and long-term (ST / LT), a yes/no answer with notes on whether a wash sale check was performed across household accounts, and transaction costs.